**Which flag changes the server that `ant` talks to?**

That is `--base-url`, a global flag of the Anthropic CLI that overrides the API host for the command it is on:

```sh
ant models list --base-url https://api.anthropic.com --format json
```

Replace the URL with the host you need, such as a proxy or gateway. The `ANTHROPIC_BASE_URL` environment variable can also override the host, with one exception to remember: from `ant` 2.17.0, a request made with `--profile <name>` ignores that variable. To inspect the requests being sent, add `--debug`, which prints them to stderr, and review that output before sharing it because bodies print in full.